**Contents of a tool `description` in the Claude API**

`description` is a plain text field in a user-defined Claude tool. A complete one covers four areas:

- the job the tool performs
- the situations that call for it, and those that don't
- the meaning of every parameter and its effect on the tool's behavior
- important caveats or limitations

The last area includes information the tool does not return, which is worth stating whenever the tool's name leaves that point unclear.